# Comparing the three pedagogy postures of the legal-clinic draft skill

How much writing Claude does under the draft skill, part of the legal-clinic plugin in Anthropic's claude-for-legal repository, depends on a setting called `pedagogy_posture`. The skill reads it from the supervisor guide for the practice area, at `~/.claude/plugins/config/claude-for-legal/legal-clinic/guides/<practice-area>.md`. Three values exist.

| Posture | Who writes first | What Claude is told to do | When Claude supplies text |
|---|---|---|---|
| `guide` (default) | The student, section by section | Produce the structure and checklist, then give feedback on register, reading level, required elements and what the student missed | It offers to fill a section only once the student has tried once |
| `assist` | Claude | Produce the work product and flag items for student review | From the start; the student edits and learns by reviewing |
| `teach` | The student | Give feedback and ask leading questions when the student is stuck | One model paragraph after two attempts, only for the section where the student is stuck |

The `teach` posture differs in two further ways: Claude is told not to produce the work product, and it tracks what the student got right and wrong so that the supervisor can see progress.

When no guide exists for the practice area, or the guide sets no posture, the skill falls back to `guide`.

All three postures share one disclosure. The output always includes this line, which separates the student's work from the skill's:

```
**Pedagogy mode: [assist/guide/teach]** — set by your supervisor's guide. This means I [description of what the student did vs what the skill did].
```